A pediatrician planning to leave a hospital job and open her own office is working out how long her savings must last before insurers start paying her. The wait depends on getting in network, meaning under contract with the insurer, and on being credentialed, which involves a check of her licenses.

Curative CEO Fred Turner named this gap in Anthropic's November 10, 2026 article about the insurer: "If you start a medical practice and it takes three months to get in network and credentialed, you're just not getting paid for three months." For that reason, he believes faster contracting helps small practices stay independent.

At Curative, the contracting agent Gwen can take a practice from web form to signature in as little as an hour, after which a separate credentialing agent checks licenses.